**`continuousAccessEvaluation` on the Microsoft 365 server entry**

`continuousAccessEvaluation` is a value that the built-in Microsoft 365 entry of `managedMcpServers` began accepting in Claude Desktop v1.49585.0 (2026-09-08). That entry is the one identified by `"server": "microsoft365"`. The setting is either `enabled`, which is the default, or `disabled`, which keeps standard one-hour tokens. Changing it affects tokens issued after the connector next starts. The two relevant fields of the entry look like this:

```json
{
  "server": "microsoft365",
  "continuousAccessEvaluation": "disabled"
}
```